An online chess coaching site runs on TypeScript and spawns a local Model Context Protocol (MCP) server that analyzes positions. Its `package.json` lists only the Anthropic package, and the developer now has to both open the connection to that server and pass its tools to Claude.

Those two jobs take two libraries. The MCP SDK supplies the client that talks to the server, and the Anthropic SDK supplies the client-side MCP helpers, functions that turn MCP types into Claude API types. Using the helpers in TypeScript means installing both, which one command does:

```bash
npm install @anthropic-ai/sdk @modelcontextprotocol/sdk
```

With both in place, `mcpTools(tools, mcpClient)` converts the analysis server's tools for `client.beta.messages.toolRunner()`, the SDK's tool runner, which executes tools automatically. No hand-written conversion code is needed.